No human has typed anything, yet a one-turn hint seems to have vanished. The agent in question checks library catalogs on Claude Opus 5.6, and its hint to prefer large-print editions stopped reaching the model right after the first tool call returned.

This is how turn-scoped system messages behave in the Claude Messages API. A `role: "system"` message with `clear_at: "next_user_message"` (beta header `mid-conversation-system-clear-at-2026-08-21`) is cleared as soon as any `role: "user"` message follows it in `messages`, and tool results travel in user messages. This one is enough:

```json
{
  "role": "user",
  "content": [{ "type": "tool_result", "tool_use_id": "toolu_01", "content": "3 editions found" }]
}
```

From that request onward, the hint stays in the array, but the model no longer receives its text and it costs no input tokens. To keep the hint in view through a client-side tool loop, append it again after each `tool_result` message.